**Can I learn from the knowledge-wiki notebook without running it? I heard the outputs are already in there.**

You can. The notebook of the knowledge-wiki quickstart in anthropics/claude-quickstarts is `distill_documents_into_knowledge_wiki.ipynb`, and every cell ships with the real output from the recorded run, so it reads as a worked case study with nothing executed. If you do run it, run it top to bottom. Besides building and querying the wiki, the notebook checks what ran against the platform's records, measures what a question costs with the wiki and without it, and points to the dreaming cookbook for keeping the wiki current from your agents' transcripts.